**Running a work account next to a personal one in Claude Code**

Two Claude Code accounts can be used side by side when each has a separate configuration directory. Leave one on the default `~/.claude` and send the other to a path such as `~/.claude-work` through `CLAUDE_CONFIG_DIR`. An alias saves typing the variable every time:

```bash
alias claude-work='CLAUDE_CONFIG_DIR=~/.claude-work claude'
```

Settings, session history, and plugins for the work account are then stored under its own path. The `~` shorthand works in this shell alias, but a settings file needs the absolute path.